**Finding the detail behind a generic Claude apps gateway error**

A developer who receives `upstream rate limit exceeded` with a `429` through the Claude apps gateway is reading generic wording. The gateway substitutes such per-status copy for every status other than `400` and `413` when the upstream isn't `provider: anthropic`, since that upstream's message can reveal account IDs, role ARNs, and project IDs. Error bodies from the Anthropic API are passed along as they are. An operator who needs the non-Anthropic provider's complete message will find it in the gateway's operational log.